`com.anthropic:anthropic-java` identifies the Anthropic Java SDK for the Claude API, whose latest version is `3.27.0`. It follows the builder pattern and handles async work with `CompletableFuture`. The Anthropic PHP SDK, `anthropic-ai/sdk` on Packagist, has `1.25.0` as its latest version. It also follows the builder pattern and adds value objects.